Declined and failed are different outcomes for a Claude API request. Some models have safety classifiers that can decline a request, and when that happens the application receives a normal response in place of any error. Code that reads only the error path therefore does not see the decline. Claude Platform refers to these declines as classifier refusals.